To get a ranked table of leads, each carrying a fit score against an ideal customer profile (ICP), a Claude Code or Cowork user can start from a plain-English description of that profile. Three steps lead to the table: Apollo looks for companies that match, enriches their firmographic (company-level) data in bulk, and identifies decision-makers. This workflow is the ICP-driven prospecting skill of the Apollo plugin, listed in the Claude plugin marketplace.